**Q: Claude wrote my analysis script from a description of my patient data's columns and tested it on made-up rows. Now it throws an error on the real file. Can I just paste the error into the chat?**

Read it through first. AI Fluency for Scientists, a beta course on Claude Academy, says to run the code on your real data outside Claude, on your own computer. It also says to check both errors and results for patient or other restricted data before you paste them back into Claude. That check applies to successful output as much as to failures. You shared no data to get the script, and screening whatever you paste back is how you keep restricted data out of the chat while debugging.